If you called off a usage-limit wait in Claude Code and then changed your mind, the task will not pick itself back up, because no new wait begins unprompted for the rest of that reset window. You have two ways forward: send a prompt yourself, or restart the wait by choosing the row beginning **Wait here, then continue automatically** in the `/rate-limit-options` menu. The effect of your cancel doesn't carry over to the following claude.ai reset window, which begins with a clean slate. This applies to Claude Code v2.1.234 or later, where the wait is available.